Failures of the Compliance API's Delete project call on a project in the new projects experience (`is_coordinated: true`, Claude Enterprise only) sort into three groups by response. The status tells the caller which problem to work on.

| Response | What it points to |
| --- | --- |
| 403 | Organization settings refused the delete |
| 409 | The project has sessions that block the delete |
| Timeout, 429, or 5xx | A partial delete and retry situation |